ID verification is an accepted method for confirming that a user of Claude, Anthropic's consumer product, is 18 or over. The user takes a photo of an ID, such as a passport, driving license or national ID card, and uploads it from their device. Accepted IDs vary by country and by provider (Yoti or Persona), and the available verification options may vary as well.